**Built-in Agent Skills for cloud-hosted and sandboxed agents**

Built-in skills are Agent Skills bundled with the agent itself. For an agent that runs in a container or on a remote server, and so lacks access to the user's local filesystem, they can be packaged as static assets within the agent's deployment artifact. Packaged that way, they are available in every session, and the agent needs no external fetching to get them.